**What should a CI script parse to check plugin eval results, and will the format shift under me?**

Parse either `aggregate-result.json` or the `--json` output of `claude plugin eval`. They are the same document, and it carries `schemaVersion: 1`. With `--json` alone the document goes to stdout, and with a path ending in `.json` it is written to that file:

```bash
claude plugin eval . --trust-plugin --json results.json
```

Here `--trust-plugin` skips the first-run trust prompt, so use it only for a plugin you'd run on your own machine. As for stability, later Claude Code versions can add fields to the document. Write the script so that it ignores any field it doesn't recognize.